**Legal information, travel and workplace services: early Claude 2 users on Amazon Bedrock**

The customers that Anthropic profiled in its August 23, 2023 post about Claude 2 on Amazon Bedrock came from three different industries, and the post described a distinct purpose for each.

In the legal field, the example was LexisNexis Legal & Professional. Anthropic presented it as a leading global information and analytics provider whose customers spanned more than 150 countries and included law firms along with corporate, government and academic markets. The post also noted the company's commitment to developing AI solutions responsibly and with human oversight. This use was stated as a plan: Claude 2, accessed via Amazon Bedrock, would help power LexisNexis' legal AI capabilities.

Travel was represented by Lonely Planet, whose use was already under way. Its team was applying Claude 2 on Amazon Bedrock to decades of travel content, with the aim of helping customers plan memorable trips.

The third company, Ricoh USA, offers workplace solutions and digital transformation services meant to manage and optimize the flow of information across businesses. It was bringing generative AI into its operations with Claude 2 on Amazon Bedrock. Ashok Shenoy, Vice President of Portfolio Development, described the need this way: "We wanted to integrate a large language model that could produce high-quality training datasets while preserving data integrity and customer security." He said Ricoh USA selected Claude 2 on Amazon Bedrock because it was proficient at generating that data and adhered to stringent standards, among them HIPAA and SOC II.